**Design question for structured outputs with the Claude Java SDK: several response types need the same `city` data. Does it matter whether I embed a class or extend it?**

It matters for the shape of the JSON. Both patterns let classes share structure. Composition, where a class has a field of another class type, nests an object under that field's name. Inheritance yields a flat object in which base and derived properties sit at the same level.

```java
static class Place { public String city; }

static class Venue {                  // composition
    public Place place;
    public String name;
}

static class Stadium extends Place {  // inheritance
    public String name;
}
```

Output for `Venue`:

```json
{ "place": { "city": "Lyon" }, "name": "Main Hall" }
```

Output for `Stadium`:

```json
{ "city": "Lyon", "name": "North Arena" }
```

Pick the one that matches what the code reading the JSON expects.